About 9,000 employees a month were using Claude at one technology solutions provider, more than used any other AI tool there, after a first month with only a couple hundred users. Anthropic reports these figures in its case study on World Wide Technology (WWT). It describes the growth as bottom-up, since staff who were given Claude and encouraged to experiment discovered hundreds of uses, among them quote preparation and customer research.